**Waiting for the end of a TypeScript SDK stream**

What code awaits on a `MessageStream` depends on what it needs once streaming finishes. The Anthropic TypeScript SDK offers three choices on the object from `anthropic.messages.stream()`. Code that only needs to know the stream has finished, with no value returned, awaits `.done()`. Code that wants just the text of the last message awaits `.finalText()`. Code that wants the whole last message the API sent, and is prepared for a throw when there is none, awaits `.finalMessage()`.

```ts
try {
  const last = await stream.finalMessage();
  console.log(last);
} catch (error) {
  console.error(error); // thrown if no such message exists
}
```